**Go SDK, Claude Managed Agents: session goes idle, so I break out of the stream loop. Correct?**

Only sometimes. Look at the stop reason on `anthropic.BetaManagedAgentsSessionStatusIdleEvent` before leaving. A `StopReason.Type` of `"requires_action"` means the session is waiting on you, so keep streaming. Break for any other stop reason:

```go
tail:
for stream.Next() {
    switch event := stream.Current().AsAny().(type) {
    case anthropic.BetaManagedAgentsSessionStatusIdleEvent:
        if event.StopReason.Type != "requires_action" {
            break tail
        }
    }
}
```

Here `stream` is the result of the beta method `client.Beta.Sessions.Events.StreamEvents`. The label makes `break` exit the `for` loop rather than just the `switch`. Answer each paused tool call at that call's own event as it comes through the stream. The idle case only decides whether the loop continues.